**Isn't the server API key limited to files it uploaded itself?**

*I was going to hand it to a teammate for a small script against our self-hosted Claude Managed Agents server. I figured it would only see that script's files.*

It has no such limit. In the Files API, which is in preview on self-hosted Claude Managed Agents, the server API key reaches every file, the same reach that administrators have. A script that holds the key isn't confined to its own uploads.

The narrower scope that you have in mind belongs to people with the `developer` or `user` role. They reach only their own uploads and the files of sessions that they can read. If your teammate's script needs just its own files, those roles fit the job more closely than the server API key does.